Scaffolding quotes at a hire firm are calculated by aging scripts, and the lone developer wants an AI helper that can work on that code. With Claude Managed Agents and the TypeScript SDK, she first creates an agent (a reusable, versioned configuration) and then a session. Here `client` is `new Anthropic()` and `environment` was returned by `client.beta.environments.create`.

```typescript
const agent = await client.beta.agents.create({
  name: "Coding Assistant",
  model: "claude-opus-5-6",
  tools: [{
    type: "agent_toolset_20260401",
    default_config: { enabled: true, permission_policy: { type: "auto" } },
    configs: [
      { name: "web_fetch", enabled: false },
      { name: "web_search", enabled: false },
    ],
  }],
});

const session = await client.beta.sessions.create({
  agent: { type: "agent", id: agent.id, version: agent.version },
  environment_id: environment.id,
  async_tools: { type: "enabled" },
});
```

Both web tools are off. The `auto` policy lets a tool call pause for approval: answer `deny` when nobody is watching, and never answer `allow` to every paused call. In production, `agents.create` runs during setup, outside the request path.